Lena wrote an alert meant to fire whenever someone at her company installed a non-official Claude Code plugin. She copied the filter from her query on plugin loading, matching names equal to `third-party`, and the alert never fired even after a colleague installed one in front of her.

The two OpenTelemetry events that Claude Code exports handle names differently. The plugin loaded event substitutes the literal string `third-party` for community and third-party tier names. The plugin installed event does not substitute anything: for non-official plugins it leaves the name fields out altogether. Both behaviors hold unless `OTEL_LOG_TOOL_DETAILS=1` is set. Lena can rewrite her alert to look for installed events whose name fields are missing, or set `OTEL_LOG_TOOL_DETAILS=1` so the installed event carries the names.